Support agents at a broadband company get a suggested reply from Claude while the customer waits on the phone. The developer put `'timeout' => 5.0` into the PHP client's `requestOptions:`, yet slow requests keep running past five seconds as though nothing had been set.

The Claude API PHP SDK doesn't enforce its own `'timeout'` request option, so that option alone has no effect. A real timeout goes on the HTTP client, which is handed to the SDK under the `'transporter'` key. With Guzzle:

```php
use Anthropic\Client;
use GuzzleHttp\Client as GuzzleClient;

$client = new Client(requestOptions: [
    'transporter' => new GuzzleClient(['timeout' => 5.0]),  // seconds
    'maxRetries' => 2,  // the default
]);
```

Guzzle's value is in seconds, and 2 is the default retry count. The five seconds apply to each attempt. Because a timed-out attempt is retried, the whole call can still take longer than five seconds.